Amazon Bedrock reports a schema mismatch from Claude Sonnet 5.6 as an error, while elsewhere the mismatch can show up as a stop reason. Such mismatches are rare, and they concern both strict tool use and structured outputs. The earlier Sonnet and Haiku models that a migration to Claude Sonnet 5.6 starts from don't return this stop reason, so add a handler for it: discard the response and retry a limited number of times. The value to match is `schema_enforcement_failed`.